**Design system setup in Claude Design: the four steps**

Design system setup in Claude Design has four steps for the designers who handle it:

1. Create the organization in Claude Design.
2. Complete the onboarding flow.
3. Upload brand assets, such as codebases, slide decks, or other design references.
4. Validate that Claude generates designs consistent with the brand.

Anthropic recommends drawing on designers from both brand design and product design, so that the resulting system covers brand identity as well as product UI patterns.